# A pairing session: splitting per-user cost by product

Two developers at a Claude Enterprise organization were looking at a Python job built on `client.beta.organization.analytics.user_cost_report.list(...)`, a legacy call that returns one row per user. Finance had asked to see each user's cost divided by product.

The senior developer said the request was a reason to adopt the Usage and Cost Analytics API, which is in beta, because it groups by `actor` or `actor_type` together with other dimensions on usage and on cost. She typed the replacement:

```python
client = anthropic.Anthropic()

rows = client.beta.organization.analytics.cost.list(
    starting_at="2026-09-01T00:00:00Z",
    ending_at="2026-10-01T00:00:00Z",
    actor_types=["user_actor"],
    group_by=["actor", "product"],
    limit=100,
)

for row in rows:
    actor = row.group.actor
    if actor is not None and actor.type == "user_actor":
        print(f"{actor.user_id} {row.group.product}: {row.cost.amount}")
```

Her colleague asked why `row.actor` and `row.amount` had vanished. Dimensions now live in `group` and metrics in `usage` or `cost`, she explained, so they became `row.group.actor` and `row.cost.amount`. The `None` and type checks belong before any read of `user_id`.

He wondered whether their `cost_report` job would change as much. It would change more, she said. `cost_report` and `usage_report` return time buckets, oldest first and including empty ones, with at most the top 100 groups in each, and `limit` counts buckets. The new endpoints return a row for every combination with data, ranked by `order_by` and stamped with its own `starting_at` and `ending_at`, and `limit` counts rows.

She listed the remaining reasons to migrate: getting every group in every bucket, ranking rows by a chosen metric over the whole range or ordering them by time bucket, sharing one integration with Claude Console organizations, and reporting by claude.ai project and project tag where the organization has access to project tags.